**Revoking unused credentials** is the final stage of correcting a wrong MCP tunnel domain or ID in Claude Enterprise. It has five ordered steps. First, an Owner revokes the setup tokens obtained for the correct tunnel. Second, you compare certificate authority (CA) fingerprints across installs. Third, an Owner revokes credentials on the wrong tunnel. Fourth, on Helm, you delete the old connect token Secret if you replaced it. Fifth, with Argo CD, you restore `setup.skip` and automated sync. For a research preview tunnel, the procedure applies only on release 3.0.0 or later.